Owen, a freelance web developer, tried to add a client's plugin catalog to Claude Code and got `Failed to clone marketplace repository:` followed by `HTTPS authentication failed`. He was about to regenerate his tokens.

He should check the repository first. When Claude Code adds or updates a marketplace (a plugin catalog) from a git repository, `SSH authentication failed` and `HTTPS authentication failed` don't always point to a bad login. The same message appears for a misspelled `owner/repo`, for a repository that doesn't exist, and for a private repository the user can't see. Owen can open the repository URL in his browser or run this in his terminal:

```shell
git ls-remote <url>
```

Either check confirms that the repository exists and that he has access. If the repository turns out to be right, credentials are the cause.